Tool-returned and top-level `search_result` blocks serve different retrieval timings in the Claude Messages API. A custom tool that returns these blocks of citable content supports dynamic RAG (Retrieval-Augmented Generation): the content is fetched at runtime and cited in the response. Blocks placed directly in a user message suit pre-fetched or cached content. With citations enabled, a supported model such as claude-opus-5 cites both kinds automatically. Managed Agents accepts only the tool-result route.